**Hand-rolled Python agent loop. Do I need pydantic to check streamed tool arguments?**

Pydantic is one option, and explicit type checks are the other. What isn't optional is the check itself: with `eager_input_streaming` on, the Claude API doesn't validate the input, and a manual loop has no helper doing it.

```python
ok = isinstance(block.input.get("path"), str) and isinstance(block.input.get("contents"), str)
```

A TypeScript manual loop does the equivalent with `schema.safeParse(block.input)`. In either language, handle a schema failure exactly as you'd handle invalid JSON: the tool doesn't run.

Clients that consume raw SSE or use cURL have one extra step. They run a strict `JSON.parse` over the accumulated fragments first, then validate the result against the schema.